**Troubleshooting: looking for Claude Opus 4.8 information in the wrong place**

*"I opened the system card to find the prompt that Claude Opus 4.8 uses on claude.ai."*
The published prompt has its own home. The system prompt that Claude Opus 4.8 runs with on claude.ai and the Claude apps appears in the system prompts release notes of the Claude Platform docs: https://platform.claude.com/docs/en/release-notes/system-prompts/overview#claude-opus-4-8.

*"I read the system prompt release notes hoping for safety results."*
Safety evaluations are the subject of the system card. For Claude Opus 4.8, that document is at https://www.anthropic.com/claude-opus-4-8-system-card, and it records deployment decisions for the model as well.

*"My spreadsheet uses one cache read percentage for every model, and the totals look wrong."*
The price of a prompt caching read depends on the model. Claude Opus 4.8 charges $0.50 per million tokens against a $5 base input price, which is 10%. On Claude Opus 5.6 the rate is 5% of base input, and on Claude Fable 5.2 it is 2.5%. Rebuild the sheet from https://platform.claude.com/docs/en/about-claude/pricing, where the full list of Claude prices includes caching rates and batch discounts.

*"I know that `claude-opus-4-8` names the model on the Claude API, but I don't understand aliases or pinned snapshots."*
Those terms are the topic of Model IDs and versioning, found at https://platform.claude.com/docs/en/about-claude/models/model-ids-and-versions. It explains the workings of model IDs, aliases and pinned snapshots.